**The `agent-memory-2026-07-22` beta header**

`agent-memory-2026-07-22` is the `anthropic-beta` header value for calls to the Claude Managed Agents `/v1/memory_stores` endpoint and its sub-resources. It takes the place of the usual `managed-agents-2026-04-01`, and a request carrying both returns a 400.

```
anthropic-beta: agent-memory-2026-07-22
```

The SDKs and the `ant` CLI switch values automatically. With raw curl, the developer replaces the value for that call and never appends it. Attaching a memory store to a session counts as a session call, so that request still uses `managed-agents-2026-04-01`.